A Go developer wants a research agent that compiles market briefs. She would prefer not to host tool execution or sandboxes, and she is staring at an empty project, unsure what to create first.

Claude Managed Agents (beta) fits: it is an Anthropic-hosted surface for stateful agents, with hosted tool execution, persistent agent configs, and per-session sandboxes. To scaffold one, she runs a `claude-api` skill subcommand in Claude Code:

```text
/claude-api managed-agents-onboard
```

An interview begins. It explains the mental model of Agent configs versus Sessions, where an agent is created once and a session is started for every run. The skill then templates an agent config, configures environments and tools, and sets up the session loop. At the end it emits runnable code in her language. Go is among the eight covered, alongside Python, TypeScript, C#, Java, PHP, Ruby, and cURL.